**Q: I keep getting 403s from srt-proxy that have nothing to do with the domain list: `opaque_tunnel`, `plaintext_header_set`, `bodyless_method_body`. What do these mean?**

They are `X-Deny-Reason` values from srt-proxy, the standalone proxy of Anthropic's Sandbox Runtime, which consults a separate decider process about requests. All three come with status 403.

- `opaque_tunnel`: the CONNECT would not be TLS-terminated, and proxy-only mode refuses opaque tunnels.
- `plaintext_header_set`: the decider allowed a plain-HTTP request with header sets while `--plaintext-header-set` is off. That flag is off by default so that a credential never travels in cleartext.
- `bodyless_method_body`: the decider asked for the body of a `GET`, `HEAD` or `OPTIONS` request that has one.